**Why does a plugin load on the SSH host without its hooks?**

*Q: The plugin works in my Claude Desktop SSH remote session, but its hooks never fire on the server. Could our organization's setup be the cause?*

A: Several setups leave the hooks behind on the device while the plugin runs on the host. Check for these:

- The device is configured through the Enterprise Admin Console.
- Your inference provider is the Claude API.
- A Claude apps gateway gives Code sessions `code` settings, as opposed to `cli` settings.
- The device's Claude Code managed settings block the plugin's hooks on the device, for instance through `allowManagedHooksOnly`, or through a `strictKnownMarketplaces` list that doesn't allow the marketplace the plugin came from.

The list isn't exhaustive, since properties of the plugin itself can have the same result.